**Q: We're on Claude Enterprise and I'm an Owner. If we restrict models, I'm exempt, right? And do role limits hit regular Users?**

You aren't exempt from organization-level changes. Disabling a model or capping its effort level (computation per response) for the organization affects every member, including Primary Owners, Owners, Admins, and Users. Role-level rules are narrower: model access and effort limits set on a custom role affect only members whose role is set to "Custom." Someone with the User, Admin, or Owner role can use every model enabled for the organization, up to the organization's effort cap for that model. So role limits don't reach regular Users, while organization limits reach everyone, you included.